**`SecureStore` in the Zoom plugin's mobile OAuth example**

`SecureStore` is the secure storage that the OAuth guide of the partner-built Zoom plugin (Anthropic's knowledge-work-plugins repository) uses to hold the `state` value in mobile apps without server-side sessions. The `state` parameter protects against CSRF (Cross-Site Request Forgery). The app saves it under the key `oauth_state`, reads it back in the callback, throws an error if it differs from the received state, and then deletes it.

```javascript
const state = generateRandomString();
await SecureStore.setItemAsync('oauth_state', state);

const storedState = await SecureStore.getItemAsync('oauth_state');
if (receivedState !== storedState) {
  throw new Error('CSRF detected');
}

await SecureStore.deleteItemAsync('oauth_state');
```